**The form has a box about an Asana plugin. Uncheck it?**

*Hi! I'm adding Asana to Claude Tag and there's an option to include the Asana plugin. I usually untick extras like that. And a colleague says her form didn't show it at all, so now I'm confused.*

Leave it selected. The Asana plugin, from Anthropic's plugin marketplace, is how Claude learns to call Asana's API, so the connector should be paired with it. When the Claude Tag connect form offers to include the plugin, keeping the box ticked takes care of that. When the form makes no such offer, as in your colleague's case, add the plugin yourself on the Claude Tag Skills and plugins tab (https://claude.ai/admin-settings/claude-tag?access=plugins).